**Establishing the factual basis of a financial analysis in Claude**

Before Claude calculates ratios or drafts a memo, it needs figures to work from. SEC filings and company fundamentals can come through the Daloopa integration, and comprehensive market data can come through S&P Global. Either provider may require its own subscription or API key, so a user should check access with each one. Gathering data from these integrated sources is called the Retrieve phase, which precedes the Analyze and Create phases of Claude's financial analysis workflow.